An admin on a Claude Enterprise plan may ask what is retained after a third-party skill has been checked for malicious content. Only the outcome and basic metadata are kept, and the copy made for the check is deleted when the check completes. That is the retention behavior of skill and plugin scanning, which reviews skills and plugins at the moment a member or owner uploads or edits them and returns pass, warn, or fail.